`last_error` and `last_error_at`, the message and time of the most recent failed delivery to an Anthropic telemetry destination, always change together. A later successful delivery doesn't clear them. If `last_success_at` is later than `last_error_at`, a delivery has succeeded since that failure. The Anthropic Terraform provider returns all three under `delivery_health.traces` in the `anthropic_beta_telemetry_destinations` data source.